A status page for a small translation agency runs one test prompt against Claude and displays the reply. The owner would also like the page to show the HTTP status and headers of that exchange, which the message value alone doesn't give the Rust developer.

Chaining `with_response()` before `.await` solves this in the Anthropic Rust SDK (beta). The call then returns a value holding the status, the headers and the body. `status()` and `headers()` read the first two, and `into_body()` yields the body, whose `text()` is the message text:

```rust
let response = client.messages().create(params).with_response().await?;
println!("{} {:?}", response.status(), response.headers());
println!("{}", response.into_body().text());
```

Because the method is added to one call, the agency's other requests keep returning plain messages.